# AWS profiles, files and the CLI in Claude Desktop on 3P

Three managed-configuration keys in the Bedrock group tell Claude Desktop on 3P which AWS credentials to use and where to find them. All three take strings.

The first is `inferenceBedrockProfile`, labelled "AWS profile name" and available since version 1.2581.0. Its value is the AWS named profile that supplies inference credentials.

The second, `inferenceBedrockAwsDir` ("AWS config directory", also since 1.2581.0), points to the folder that contains the AWS config and credentials files. When no bearer token is set, the folder defaults to `~/.aws`.

The third arrived later, in 1.13576.0. `inferenceBedrockAwsCliPath` ("AWS CLI path") holds the absolute path of the `aws` executable. An administrator who leaves it unset gets a lookup on PATH.

The profile name also matters beyond the local computer. When a Code session runs over SSH on a Linux or macOS host, it signs in with the profile of that name on the host. Suppose the key is set to `claude-inference` and a developer works on two build servers: she needs a profile called `claude-inference` on both, and so does every colleague who connects to them. That remote profile should carry inference access and nothing more, because the `aws` commands that Claude runs on the host use the same profile. One exception applies: with `claudeCodeProcessWrapperEnabled` on, a host's launcher leads.

All three keys are consent required. A value from a bootstrap server waits for the user's approval unless machine-scoped device management set the server's address, and `trustBootstrapDelivery` overrides that default.